# Lookup guide: from a need to an advisor tool setting

Find your goal in the left column. All rows concern the definition of the advisor tool in a Claude Messages API request's `tools` array. The tool is in beta (header `advisor-tool-2026-03-01`) and lets the executor model that runs the task consult a separate advisor model.

| You want to | Use | Keep in mind |
| --- | --- | --- |
| Choose which model gives advice | `model`, for example `claude-opus-5-6` | It is required, and it must form a valid pair with the executor. |
| Know the rate for advisor calls | `model` again | Calls are billed at the advisor model's rates. |
| Read the advice in your application | A plaintext advisor such as `claude-opus-4-8` | The executor must accept it, and some executors accept only advisors with encrypted advice. |
| Cache the advisor's own transcript | `caching` | It is specific to the advisor tool and only turns caching on or off. |
| Apply a generic tool property | `cache_control`, `allowed_callers`, `defer_loading` or `strict` | All four are accepted here as on any tool definition. |
| Try another advisor mid-conversation | A new `model` value | This edits `tools`, which needs care if the conversation has thinking blocks. |

Three of these rows come down to one field. Because `model` decides the billing rate and also whether advice is readable, settle the executor and the advisor together: an executor limited to encrypting advisors rules out reading the advice, whatever else the definition contains.

The two cache rows are easy to merge by mistake. Setting the generic `cache_control` is not the same as setting `caching`, which stays off until given `{"type": "ephemeral", "ttl": "5m"}` or the `"1h"` form.